How serious a complaint is depends on context, so the decision is left to the business owner rather than to a cutoff number. Every escalation or complaint in mail or Slack is simply brought to the owner's attention. That approach defines the Watch List in the business-pulse skill of Anthropic's Small Business plugin, which sets no numeric thresholds for it.